A renewable energy company's tool relabels a claude.ai project when it moves between divisions, changing cost center and team together. The developer wrote rollback code, worried that one label might be accepted and the other refused.

That half-applied state doesn't arise. An update to project tags (Claude Enterprise, Admin API, beta) changes nothing at all if the API refuses any one of the tags in it. It also touches only the tags that it names, so the project's other tags stay as they were. In the Python SDK:

```python
import anthropic

client = anthropic.Anthropic()

project_tags = client.beta.organization.apps.projects.tags.update(
    "claude_proj_01KGp4eZNug9ri4kE35RSppq",
    tags={"cost_code": "CC-2075", "team": "people"},
)
```

The response is a `project_tags` object. It holds `claude_project_id` and a `tags` map with every tag on the project after the change, including those the request left alone.